Context-aware tool selection is Pattern 4 in Anthropic's "The Complete Guide to Building Skills for Claude", used when the same outcome needs different tools depending on context. Its key techniques are clear decision criteria, fallback options, and transparency about choices. The guide's sample file-storage skill picks among MCP connections with this decision tree, then explains to the user why that storage was chosen:

```markdown
### Decision Tree
1. Check file type and size
2. Determine best storage location:
   - Large files (>10MB): Use cloud storage MCP
   - Collaborative docs: Use Notion/Docs MCP
   - Code files: Use GitHub MCP
   - Temporary files: Use local storage
```